The owner of a small flower shop has had an uneasy week. A supposed supplier texted him a web address he doesn't recognize, an unfamiliar number keeps calling, and he needs a new password for his ordering account. He would rather not hunt down a separate website for each job, and he asks whether one addition to Claude covers them.

The Bitdefender connector for Claude groups these jobs together. It includes five items: a Link Checker, a Phone Number checker, a Password Generator, a Digital Footprint Checker and Product Recommendations. Going by their names, the first three line up with his web address, his unknown caller and his new password. All five belong to a collection of free tools that, according to the listing, help users avoid malware, phishing attempts and counterfeit websites. He can add the connector from its page in the Claude marketplace on claude.com.